`files` and `generated_files` entries differ by one field in Anthropic's documented example response for Get chat messages, the Claude Compliance API endpoint for Claude Enterprise chat content. Both show `id`, `filename`, `mime_type`, `size_bytes` and `md5`. Only the `files` entry, which describes a user's attachment, adds `created_at`. The `generated_files` entries, which describe files the assistant created through tool use, stop at `md5`. The `files` entry reads:

```json
{
  "id": "claude_file_01UaT9wBcDfGhJkLmNpQrSv7",
  "filename": "dashboard_mockup_v1.pdf",
  "mime_type": "application/pdf",
  "size_bytes": 482133,
  "md5": "56367e4d2705cc9c025ad07424e944f0",
  "created_at": "2026-04-10T08:09:10Z"
}
```